**What `code-explorer` returns**

The `code-explorer` agent of Anthropic's Feature Development Plugin analyzes existing code, and its output has five parts:

- entry points with file:line references, which pair a file path with a line number
- a step-by-step execution flow
- key components and their responsibilities
- architecture insights
- a list of essential files to read

The agent runs automatically in Phase 2 of the `/feature-dev` workflow and can also be launched manually.